**Q: My understanding is that Archera works inside our own cloud account and doesn't take the account over. Have I got that right?**

Yes, that matches what Archera says. Its listing in the Claude marketplace states: "Everything runs in your own cloud account — no account takeover, no bulk-buy, no arbitrage." So by Archera's own description, the planning, buying and managing of commitments on AWS, Azure and Google Cloud happens in the customer's account, and three practices are ruled out. Archera does not take over the account, it does not bulk-buy, and it does not engage in arbitrage.